**Per-subcommand prefixes for chained bash commands**

A chained bash line such as `cd /tmp && git fetch && git push` contains several subcommands, and Claude Code used to treat the entire line as one command when it suggested a prefix to always allow. The suggestions were changed so that prefixes are computed for each subcommand. This improvement to "always allow" prefix suggestions came in Claude Code 2.1.59.